**Omitting `time_bucket_width` on Get Token Usage By Dimension**

`time_bucket_width` is optional on `GET /v1/organizations/analytics/usage`, the beta Claude API endpoint for token usage by dimension. When a request leaves it out, rows are not split by time, and each row aggregates the requested range. Both `starting_at` and `ending_at` are rounded down to the hour in that case. The request below is therefore reported from 09:00 to 17:00 UTC.

```
GET /v1/organizations/analytics/usage?starting_at=2026-03-02T09:20:00Z&ending_at=2026-03-02T17:45:00Z&group_by[]=model
```